**Monitoring and maintaining a Claude Code self-hosted runner after 2.1.348**

Operators can now see when all `spawn-runner` hook slots are occupied, and which failures could not be reported to Anthropic, through newly added orchestrator metrics. Those who wrap `git` themselves have a breaking change to handle: reads done without workspace trust need the wrapper to forward `PATH` and the `GIT_*` variables and to permit `config`, `rev-parse` and `--exec-path`. Both items belong to the self-hosted runner in Claude Code 2.1.348.